**Q: Found it: a helper in our Claude API chat backend rewrites the `system` prompt between calls. Which `/claude-api` subcommand deals with that?**

Use `/claude-api preserved-thinking-migration`. It addresses applications that edit, trim or reorder earlier messages, `system` or `tools` between calls, and your helper fits that description. You can arrive there from either direction: prompt caching isn't working, or you simply suspect that the code alters earlier turns. If you are already inside `/claude-api latency-optimize`, it reads the loop, points to where the change happens and offers the migration once. Accept, and the work continues in the same session. The offer depends on an actual finding, so a loop that leaves earlier turns alone doesn't get it.